Local MCP (Model Context Protocol) servers that Claude Desktop starts, including an administrator's, began starting in a fixed folder in v18.19841.1 (2026-12-01). Most desktop extensions changed the same way. The folder was home on Linux and `/` on macOS. On Windows it was `System32` for MSIX installs and Claude's program folder otherwise. Files that a server's configuration names should be given with full paths.